**Q: My subagent writes a really detailed review, but what my users see is a three-line digest. Where is the rest going?**

In the Claude Agent SDK, a subagent is a separate agent instance that your main (parent) agent spawns for a focused subtask. The parent receives the subagent's final report, but it may summarize that report when it writes its own response. The shortening happens at that step.

To get the report into the user-facing response word for word, ask the parent for it. Put the request in the `prompt` parameter or the `systemPrompt` option that you pass to the main `query()` call, for example: "Use the code-reviewer agent to review this codebase, and include its report verbatim in your response."